To display an MCP tool's widget, an application built on the TypeScript Agent SDK needs the MCP Apps `ui://` resource held by the connected MCP server. Each call fetches a single resource, identified by the server's name and the resource URI, and the result is an `SDKControlMcpReadResourceResponse`. The method for this is `Query.readMcpResource()`, which is in alpha and needs SDK v0.3.280 or later.

```typescript
// q is the Query object; uri is a ui:// resource URI
const resource = await q.readMcpResource("my-server", uri);
```